An online furniture shop's support bot needs one request for opening a conversation and another for recovering when the server-side copy has gone. The developer was about to write two separate code paths.

With message threads, the Claude Messages API beta that keeps a conversation on the server for a short time, both cases use the same create request. It carries the system prompt and the full conversation, plus `thread={"type": "create"}`. In Python:

```python
reply = client.beta.messages.create(
    model="claude-opus-5-6", max_tokens=16000, cache_control={"type": "ephemeral"},
    system=SYSTEM,
    messages=history + new_messages,
    thread={"type": "create"},
    betas=["message-threads-2026-08-12"],
)
```

Here `history` is the bot's own copy of earlier turns and `new_messages` is the current turn. On the first turn `history` is empty. On a replay, meaning a resend after a thread can't be continued, it holds everything so far. The API stores the conversation, Claude's reply included, under the response `id`.